An organization whose Claude traffic is checked by automated systems, with Anthropic's human reviewers switched off at all times, has the arrangement that Enterprise Frontier Safeguards (EFS, in beta) provides. Anthropic's automated safety monitoring looks for patterns of misuse across many requests, and nobody reads the content at that stage. Anthropic Human Review is never on with EFS. People at the customer's own organization review any findings instead.